**I activated the `cma-server` profile after logging in, so `ant` can only reach our self-hosted Managed Agents server now. The base URL variable is redundant, right?**

It is still needed. The `cma-server` profile, which `cma-server-admin login` writes for the `ant` CLI, doesn't guarantee where a request goes. If `ANTHROPIC_BASE_URL` is unset, `ant` can send a request to `api.anthropic.com` in place of your self-hosted Claude Managed Agents server, whether you activated the profile or passed it on the command. Whatever the request carries travels with it, including any key, secret, or other data.

Before running `ant`, set the variable to the URL that you used for `login`:

```bash
export ANTHROPIC_BASE_URL=https://cma.example.com
```